**Can Cowork or Claude Code be given a running token countdown?**

Neither product offers one, and Claude Managed Agents doesn't either. For Managed Agents, spend is limited through session budgets, whose amount is expressed in cents, so "500" means $5. A countdown that Claude paces itself against over many tool calls is available to applications that call the Messages API, select a supported model (Claude Haiku 5.5 and Claude Opus 4.8 are two) and send `task-budgets-2026-03-13` as a beta header. The feature, currently in beta, is called task budgets.